**WorktreeCreate example for SVN**

This WorktreeCreate command hook makes Claude Code use an SVN working copy in place of a git worktree. It reads the worktree `name` from the JSON on stdin, checks out into `$HOME/.claude/worktrees/$NAME` with the checkout output sent to stderr, and echoes the directory for Claude Code to use. Replace the repository URL with your own.

```json
{
  "hooks": {
    "WorktreeCreate": [
      {
        "hooks": [
          {
            "type": "command",
            "command": "bash -c 'NAME=$(jq -r .name); DIR=\"$HOME/.claude/worktrees/$NAME\"; svn checkout https://svn.example.com/repo/trunk \"$DIR\" >&2 && echo \"$DIR\"'"
          }
        ]
      }
    ]
  }
}
```